The `otlpHeadersHelper` script, which prints OpenTelemetry collector headers for Claude Desktop on 3P (third-party deployments), runs on one of two schedules. Chats, tasks and Code sessions run it again as tokens rotate, and if it fails they send no telemetry until it works. For SSH and WSL sessions, and any that use `grpc` or a `.ps1` file, the app runs it once, at the start. If that run fails, telemetry goes out without the script's headers, and so do the app's own events. On Windows, use an `.exe`, `.cmd` or `.bat` file.